Once a file stored through the Claude Platform Files API is no longer wanted, for instance an input uploaded for a finished Claude Managed Agents job, its ID is the value passed to remove it. An HTTP client sends the `DELETE` method to `/v1/files/{id}`. SDK code, shown here in TypeScript-style syntax, calls the `delete` method under `client.beta.files` with that ID:

```ts
await client.beta.files.delete(id);
```